**Worked example: choosing thinking and effort settings from the beta Models API**

Suppose the Claude API's beta `GET /v1/models` returns this part of `capabilities` for a hypothetical model. The values are illustrative.

```json
{
  "effort": {
    "supported": true,
    "low": {"supported": true},
    "medium": {"supported": true},
    "high": {"supported": true},
    "xhigh": null,
    "max": {"supported": true}
  },
  "thinking": {
    "supported": true,
    "types": {
      "adaptive": {"supported": true},
      "enabled": {"supported": false},
      "disabled": {"supported": false},
      "between_tools": {"supported": true}
    }
  }
}
```

*Can the caller set a thinking budget?* No. The type `enabled` means extended thinking with a `budget_tokens` value chosen by the caller, and this model does not accept it. The type `adaptive` is accepted, and under it the model decides whether to think and how much.

*Can thinking be switched off?* Two types do that. A false `disabled` entry means that a request sending `disabled` gets a 400 from this model. The same exact rule governs `between_tools`, which is true here. That type turns thinking off and returns any short progress updates written between tool calls as thinking blocks. Had the model lacked thinking support entirely, `disabled` would read true.

*Which effort levels are on offer?* The `effort` object shows support for effort (reasoning_effort) and confirms `low`, `medium`, `high` and `max`. The fifth level, `xhigh`, has a nullable entry, and `null` here gives no confirmation.

*Is `between_tools` with `max` effort guaranteed to work?* It is not. Both entries are true, yet a request that sends `between_tools` or `disabled` can be rejected for a separate reason, and one such reason is an effort level that the model does not allow with thinking off.